One tenant of a data-analytics product asks for an extra tool in the middle of a long analysis. The developer's first idea is to edit the shared assistant configuration, but no other customer should get that tool. Claude Managed Agents (beta) handles this on the session instead of the agent, which is the saved configuration that sessions reference.

UpdateSession (`POST /v1/sessions/{session_id}`) accepts changes to `agent.tools` and `agent.mcp_servers`, the agent's tools and MCP servers. Such a change is a session-local override: it applies to that one session only. There is one condition, which is that the session must be `idle` for the update. The product therefore waits until the tenant's session is `idle` and then sends the new tool list. The TypeScript method is `client.beta.sessions.update`, and the SDK adds the `anthropic-beta: managed-agents-2026-04-01` header automatically.